Ngozi maintains a web scraper for a birdwatching club's sightings archive. The scraper runs on a remote Linux machine, and she wants to check what network rules apply to that machine and possibly change them while she works with Claude. She needs to know which tools deal with this.

In the Claude marketplace, the Sprites plugin lets Claude manage Sprites, which its listing defines as hardware-isolated execution environments for arbitrary code, each one a persistent Linux computer. Among the tools of its MCP server are two for network policy:

```
policy_network_get
policy_network_update
```

The names pair a read with a change: `policy_network_get` for retrieving the network policy and `policy_network_update` for updating it. These are the two network policy tools that the Sprites listing names.